Research is a Claude feature that conducts systematic investigations across multiple sources. The investigations that it handles are ones that would take a person hours or days to carry out manually. Along with connectors and Enterprise Search, Research is one of the features that expand the reach of Claude, Anthropic's AI assistant.